Priya runs a small tutoring marketplace and is wiring up a "Connect your Zoom account" button. A tutor clicks Allow, but the connection fails with a four-digit error, 4733, and Priya wants to know what to tell her.

The OAuth skill of the partner-built Zoom plugin, in Anthropic's knowledge-work-plugins GitHub repository, includes a token lifecycle guide. It lists Zoom OAuth error 4733 as "Invalid authorization code". An authorization code is the temporary code Zoom issues when a user approves an app, and the app exchanges it for an access token. The code lives for 5 minutes and works only once, so 4733 means it either expired or was already used.

The guide's action for 4733 is that the user must re-authorize. Priya sends the tutor back through Zoom's approval step, which issues a fresh code.